**Q: So the initiating-coverage template treats the whole TAM as the company's revenue opportunity?**

No, it narrows the figure in steps. In the report template of Anthropic's initiating-coverage skill (anthropics/financial-services repository), the Total Addressable Market (TAM) part first shows current TAM for 2025, projected TAM for 2030, the compound annual growth rate (CAGR) and a breakdown by segment. A TAM growth chart shows expansion over time by segment. The company's own market opportunity is then sized separately:

```
Total TAM (2030):                $XXbn
Serviceable TAM:                 $XXbn
Company's Realistic Share:       XX%
Implied Revenue Potential:       $XXbn
```

The calculation goes from total TAM to serviceable TAM, then to the company's realistic share, and ends at implied revenue potential.